**Digest of the tunnel client image in release 3.0.0**

The tunnel client image, `tunnel-client`, shipped at version `v0.4.9` when release 3.0.0 of the Claude Enterprise MCP tunnel stack appeared on December 15, 2026. Anthropic listed this digest for it:

```text
sha256:c2c8d7e0b49f5cd892d76e9912d87a7c543d929425637d7d2fa7a57d1444f94b
```

The proxy image and the Helm chart in that release each had a different digest of their own.